**Q: A teammate who works with the Claude Console sent me their steps for enabling Covered Models with 30-day retention. My project runs on Microsoft Foundry, though. Reuse them?**

Set those steps aside. On Microsoft Foundry, the instructions to follow are in the support article "Data retention practices for Covered Models":

https://support.claude.com/en/articles/15425996-data-retention-practices-for-covered-models

The Claude Console procedure isn't the path for Foundry customers. More broadly, a Claude Console organization's data retention settings don't apply to Foundry calls, where Anthropic configures retention for each Azure subscription.

Covered Models are models that require 30-day data retention unless you qualify to use them with zero data retention. If you want to know whether you qualify, ask your Anthropic account team, even when your subscription has legacy zero data retention (Legacy ZDR) enabled.